**Should our customer start provisioning storage and a key?**

*So a customer's infrastructure team is very keen. They want their own bucket and their own key for Enterprise Frontier Safeguards, and they've offered to build both this week while we sort out our side. We serve them from Claude Platform on AWS. Do I say go ahead?*

Ask them to hold. On Claude Platform on AWS, the steps for setting up a customer's own bucket and key for Enterprise Frontier Safeguards (EFS) come from your Anthropic account team, and you need to ask for those steps before the customer creates anything. Working in parallel gets the order wrong: request the steps first, then let the customer build. The rule is identical on Claude Models on Google Cloud (Anthropic managed).